Enterprise Admin API keys for IP allowlist management are created in claude.ai by the primary owner of a Claude Enterprise organization. The owner creates the key inside the organization whose list it should manage. When used with the Admin API's IP allowlist endpoints (beta), the key reaches that organization's list and no other, and it also needs a suitable scope such as `read:ip_allowlist` or `write:ip_allowlist`.